The head of a small private equity team had a house deck whose competitor slide looked nothing like the layouts he had seen described for pitch decks. Before adopting the Pitch Agent plugin from Anthropic's financial-services repository, he wanted to know whether its written guidance would push his slides toward some standard design.

The plugin's pitch-deck skill includes a file called the Content Mapping Reference, which lists typical content for slide types such as competitive landscape, financial summary and transaction comparables. That file says of itself, "This guidance describes common patterns, not requirements." It closes with the aim: "The goal is to populate the template as designed, not to redesign it." The mapping process is described as template-agnostic, meaning its principles apply whatever the template's design. So the listed slide patterns serve as a guide to what data a slide usually needs, while his firm's own layout remains the one to fill.